# Conversation during an egress cutover

Two engineers are moving their services to new outbound addresses. Their organization's IP allowlist is on, and they edit it with the Claude Admin API (beta header `admin-ip-allowlist-2026-10-22`), where each write replaces the entire list.

**Priya:** I added the new range, kept the old one, and read the list from the new network. It worked. Can we move?

**Tom:** Not on that evidence. The allowlist endpoints pick up a change within seconds, and other traffic doesn't have to. Give it about 15 minutes and test the apps themselves from the new range. Then move the traffic, and remove the old range last, from an address that stays listed.

**Priya:** I sent `203.0.113.5/24` and the list shows `203.0.113.0/24`.

**Tom:** The API normalizes ranges. A bare `203.0.113.5` is held as `203.0.113.5/32`, and `2001:DB8:0:0::/48` as `2001:db8::/48`. If you send both of your `/24` spellings, you get 400 `ip_allowlist_duplicate_range`, with the network in `ip_range`.

**Priya:** My second write timed out. Send it again?

**Tom:** Wait a few seconds and read first. A refusal saves nothing, but after a timeout, a 503 or an automatic retry, an earlier attempt may have landed. `ip_ranges_version` depends only on the ranges, allowlist on or off, so an unchanged version means the same list. If the write did save and nothing else touched the list, repeating it changes nothing.

**Priya:** Next month's move adds 260 ranges and removes 260.

**Tom:** That's 520 changes, and one request takes 450 at most. Split it, add before removing, and build each write from the last response. Every list along the way goes live, so each needs our address. If the list were full, we'd first drop unused ranges or merge several into a broader one.